`initial_events` goes into a Claude Managed Agents session create request but does not come back out: the create response does not echo the events. They have still been persisted, each with a server-assigned ID. A client that needs those IDs reads the events back by passing the new session's ID to the list method:

```python
sessions.events.list(session.id)
```

Here `session` is the object that the create call returned.